A developer at a furniture retailer has been told to build a chat assistant that the whole department can watch and interrupt. He wants to know how another company first tackled the same goal.

Carvana, the online car retailer, wanted AI inside Slack, where entire teams could watch it work and jump in, and it built that twice on its own before adopting Claude Tag. Anthropic's case study describes both attempts. The first was a homegrown agent loop: an API call wired to a few tools, sometimes looping back for a second pass. The second came about a year before the case study and was the Claude Agent SDK wrapped in a Slack app. Both shipped, and the case study says both did the job. Carvana later replaced them with Claude Tag.